Rashid handles audiovisual systems for a university. His Windows app joins dozens of lectures to take their live feed, and he doesn't want professors interrupted by an approval request at the start of each one.

An OAuth app privilege token removes that step, according to the Windows Meeting SDK guide in the Zoom plugin for Claude, which marks the technique as advanced. For Raw Streaming, the Zoom method of getting raw data under live streaming permission, the OAuth app first requests a scope: `Meeting_token:read:admin:live_streaming` at admin level or `Meeting_token:read:live_streaming` at user level. It then calls this REST endpoint:

```
GET /meetings/{meetingId}/jointoken/live_streaming
```

Finally, the app hands the token to the SDK through the `app_privilege_token` join parameter. Rashid's hosts still need a Pro, Business, Education, or Enterprise account and a live streaming license.